**What should the screen show? Choosing a live signal for Claude Opus 5.6 and Claude Sonnet 5.6**

An application that streams from the Claude API has several ways to tell users what is happening while Claude thinks, and each answers a different question.

| The user wonders | Signal | Limits |
|---|---|---|
| How did Claude reason? | Summaries, with `display` `"summarized"` in `thinking` | On Claude Opus 5.6 and Claude Sonnet 5.6, each summary is streamed after the reasoning finishes, and a block can be empty |
| What is Claude working on? | Thinking titles, with `display` `"titles"` | Beta; streaming requests only; requested in place of summaries; not present on every block |
| Is anything moving? | Streamed estimated token count | Beta |
| What happened between tool calls? | Progress updates | Only on models that write them |

Summaries make a poor live indicator on Claude Opus 5.6 and Claude Sonnet 5.6. Their late delivery can't be altered by any request setting, so keep the stream open and rely on titles or the estimated count for the wait.

Plan for a summary that never has text. These two models can return an empty summarized block even when the response completes in the ordinary way. To diagnose one, look at the stop reason: it indicates whether a refusal ended the reasoning or the output limit did.

Agents need the last row of the table. Where a model writes progress updates, its notes between tool calls come back as thinking blocks, and those blocks are empty by default. The agent therefore looks idle until the application shows progress updates.